Setting a budget for one turn takes some bookkeeping in an application that resumes after every pause. Sum the `usage` of each request, compare the sum with your own ceiling for the turn, and stop resuming when you reach it. This is the way to control spend with Resumable Messages, in beta on the Claude API, because `max_tokens`, a server tool's `max_uses` and `server_timeout_minutes` each apply to just one request.